**Q: Something surprised me this morning. I paused our deployment in Claude Managed Agents yesterday, yet a teammate started a run of it an hour ago. Is pause broken?**

Pause is working as designed. PauseDeployment suppresses only the scheduled triggers, meaning the firings that come from the deployment's cron schedule. Manual runs remain allowed, so your teammate could still call RunDeployment:

```
POST /v1/deployments/{deployment_id}/run
```

That request works whether or not the deployment is paused, and the run it triggers is marked `trigger_context.type: "manual"`. A paused deployment in the Managed Agents beta is therefore not locked against all activity. If nothing should run during a freeze, you also need to stop the people and scripts that call `/run` (`client.beta.deployments.run` in the Python and TypeScript SDKs).